**What if `EvaluatedPermission` is null on a custom tool call? Treat it as allowed?** *Claude Managed Agents, C# SDK.*

Don't run the tool; throw. In the Managed Agents beta, a `BetaManagedAgentsAgentCustomToolUseEvent` that has no result yet gets one of four treatments. `"allow"` means run it now. `"ask"` means get a decision and send a confirmation. `"deny"` needs nothing from you, since the server answers it. Anything else, null included, is the throwing case.

```csharp
string? permission = e.EvaluatedPermission?.Raw();
if (permission == "allow") await Run(call);
else if (permission == "ask")
{
    bool allowed = Approve(call.Name, call.Input);
    if (allowed) approved[call.ID] = call;
    await Confirm(call.ID, allowed);
}
else if (permission != "deny")
    throw new InvalidOperationException($"Not running {call.ID}: its permission is '{permission}'");
```

`Run`, `Approve` and `Confirm` are your helpers. `approved` holds allowed calls until the server echoes your confirmation.